The (`toolset_name`, `name`) pair identifies a member call from the computer use or browser use client toolset in the Claude Messages API. Using `name` by itself is unsafe for two reasons: both toolsets have members such as `screenshot`, and a custom tool might reuse a member's name. A routing table therefore needs distinct keys:

```python
("computer", "screenshot")
("browser", "screenshot")
```

When one turn holds several member calls, they form a batch action, which the application runs in order.